**Paying the startup cost once**

Logs from a radio station's playlist-scheduling project show a pattern. After every context reset, Claude spends its opening turns working out how to launch the development server, which command runs the tests, and how the linter (the tool that checks code style) is invoked. It solved all three yesterday.

For a task that crosses multiple context windows, the developer can encourage Claude to build convenience tools. A setup script, for example `init.sh`, gracefully starts servers and runs test suites and linters. Having it on disk prevents repeated work when Claude continues from a fresh context window.

```text
Create a setup script, init.sh, that gracefully starts the servers and
runs the test suite and linters.
```

The request suits the prompt for the first context window, where Claude sets up the project's framework. Prompts for later windows can then point Claude to `init.sh`.